**Adding `billing_policy` broke my request. What did I forget?**

*My Claude API call was fine until I added `billing_policy` for linked billing. Now it's `400 invalid_request_error`, no error code.*

Check two things. First, the beta header: Claude Platform linked billing is in beta, and any request that sends `billing_policy` must carry `user-profiles-billing-2026-10-01`. Without it you get this 400, and adding the header fixes it. Only requests that send `billing_policy` need that header, which is why leaving it out wasn't a problem before. Second, the contents: a `billing_policy` with a missing or invalid field produces the same status and type, also with no error code. If the header is already there, go through the fields and correct `billing_policy`.